The session threads feature of Claude Managed Agents gives each agent in a multiagent session its own thread, which you can list, interrupt, archive, and stream. Its API support in Managed Agents is listed as always on. Its status is beta, and that status holds on every model. Requests need the beta header `managed-agents-2026-04-01`.